**Q: How often should the seed company lists in the S&P Global funding-digest skill be refreshed?**

Quarterly, according to the skill's Sector Seed Companies Reference in anthropics/financial-services. Seeds are the starter companies used when a user names a sector but no companies. The reference singles out AI sector seeds as changing rapidly, due to acquisitions and new entrants. Apart from the quarterly review, it says seeds should always be validated as still active and relevant, because companies pivot, merge or shut down. Its own exclusions show such changes: it records that Convoy shut down operations in October 2023 and that Voodoo acquired BeReal in June 2024.